Three tenants have leases out for signature, and a property manager needs to know whether Claude's e-signature add-on has anything for the whole life of one agreement: making it, sending it, nudging a slow signer and getting the finished copy.

The SignWell plugin in the Claude marketplace is a Model Context Protocol (MCP) server for SignWell's e-signature workflows, and six of its tools deal with documents:

```
document_create
document_list
document_get
document_send_draft
document_send_reminder
document_completed_pdf
```

Going by the names, her steps line up with `document_create` for making a lease, `document_send_draft` for sending it, `document_send_reminder` for the nudge and `document_completed_pdf` for the finished copy. The remaining two, `document_list` and `document_get`, are named for listing documents and getting one. The listing describes the server's job as creating, sending, tracking and managing documents and templates.